**Q: Every snippet a teammate sent me for the Anthropic SDK for Java is a Gradle one-liner. We use Maven. What's the equivalent XML?**

Maven is supported as well. Declare the Anthropic SDK for Java with this dependency block:

```xml
<dependency>
  <groupId>com.anthropic</groupId>
  <artifactId>anthropic-java</artifactId>
  <version>3.27.0</version>
</dependency>
```

These are the same coordinates that the Gradle line carries, split into separate elements: group `com.anthropic`, artifact `anthropic-java`, and in this example version 3.27.0. The artifact comes from Maven Central. Once it is in your build, your Java application can use the SDK's classes to call the Claude API, provided that it runs on Java 8 or later.